**Briefing: what a `k12-lesson-plan-creation` social studies plan contains**

A social studies lesson plan produced under the `k12-lesson-plan-creation` skill (repository anthropics/k12-teacher-skills) has seven parts, arranged in teaching order:

1. At a glance
2. Compelling & supporting questions
3. Lesson goals & background for the teacher
4. Source set (2 sources)
5. Lesson sequence
6. Exit ticket
7. If you adapt this lesson

Part 2 pairs the unit-level compelling question with the narrower supporting question that this one lesson investigates, out of the 3–5 that would make up the full unit.

Part 3 prepares the teacher. It lists 1–2 SWBATs ("students will be able to" goals), specific assumed prior knowledge, and 2–3 anticipated challenges, each written as what students do, why it happens and the teacher move. It also defines 4–6 key vocabulary terms at grade level, each introduced at the moment the lesson needs it.

Part 5 carries the background content itself, as short labeled chunks the teacher says, a half page at most. Source work follows with 2–3 guided analysis questions that climb from observing, to sourcing or contextualizing, to corroborating and connecting to the supporting question. Discussion and the exit ticket come next, and the minutes must sum exactly to the period.

In part 6, students answer the supporting question with a claim and one or two pieces of cited evidence. The task fits the minutes remaining, is never a take-home essay, and comes with 2–3 success-criteria bullets. Part 7 names the 2–3 parts the lesson depends on, including its central organizer or source-work structure, each with a one-sentence reason grounded in the standard.